Imagine an assistant on Claude Haiku 5.5 that has reasoned through a hard question and is now calling tools, with only routine follow-ups ahead. The developer wants the follow-ups answered with no reasoning. The change has to wait until the tool loop has ended, because the Messages API setting should be altered only between turns. The developer should also expect cached messages to miss after the edit. The setting in question is `thinking.type`, which Claude Haiku 5.5 turns off with `"disabled"` at `high` effort or lower.